**My agent talks to several MCP servers. If one goes down or refuses its credential, how do I find out, and how do I tell which one it was?**

Listen for `session.error` events. In Claude Managed Agents (beta), a session emits this event when a Model Context Protocol (MCP) server is unreachable or rejects the credential supplied for it. The event carries `mcp_server_name`, which identifies the affected server by the name you gave it in the agent's `mcp_servers` array, and it also carries a `retry_status`.

In Java and PHP these fields are `mcpServerName` and `retryStatus`. C# uses `McpServerName` and `RetryStatus`, and Go uses `MCPServerName` and `RetryStatus`. Session creation succeeds in these failure cases, so handle the event rather than expecting the create call to fail.